`.mcp.json` and the `mcpServers` field are the two ways a Claude Code plugin can bundle Model Context Protocol (MCP) servers. The first is a dedicated file created at the plugin root, and the second is written inline in `plugin.json`. The plugin-dev mcp-integration skill marks `.mcp.json` as recommended, citing clear separation of concerns, easier maintenance and a better fit for multiple servers. It credits the inline method with keeping a single configuration file and calls it good for simple single-server plugins.